A beekeeping cooperative wants a Claude agent to clean up its hive-inspection logs, and the volunteer who codes for it has sketched a plan on a whiteboard: somewhere to work, someone to do the work, and a way to kick it off. Claude Managed Agents (beta) maps onto that plan with three kinds of `POST` request to `https://api.anthropic.com`:

- `/v1/environments` creates the environment, including its network settings.
- `/v1/agents` creates the agent, with its model and tools.
- `/v1/sessions` starts a session that ties the two together.

The link is made in the session body, through its `agent` and `environment_id` fields:

```json
{
  "agent": { "type": "agent", "id": "agent_abc123", "version": 1 },
  "environment_id": "env_abc123",
  "async_tools": { "type": "enabled" }
}
```

The agent must already exist when the session request is sent. Each raw HTTP call carries the header `anthropic-beta: managed-agents-2026-04-01`.